**How do I get the self-hosted version of Claude Managed Agents? I can't find a sign-up button.**

Access to self-hosted Claude Managed Agents is by request: contact your Anthropic account team and ask for it. Self-hosted means that you run the Managed Agents server yourself, for example on Docker Compose or Kubernetes.

Your company may have access already, because it is tied to a Claude Console organization. If you belong to an organization that has it, sign in to the Claude Console at platform.claude.com and switch to that organization. If none of your organizations has access, your Anthropic account team is the place to start.